Ten terms make up the vocabulary that a coding agent is expected to use when explaining its work to a learner of Claude Managed Agents: agents, environments, sessions, events, skills, custom tools, multiagent, threads, memory stores and session outputs. These are the platform's exact names, and using them as written is one of the rules in AGENTS.md for Anthropic's "Ship Your First Managed Agent" workshop.